Protecting the host is not the same as isolating sessions from one another, and one Claude Managed Agents self-hosted demo does only the first. It passes its single credential, the environment key, into every container, where an agent is able to read it from the container's environment. The setup is all `ant` CLI: `ant beta:worker poll` on the host and `ant beta:worker run` in each Docker container. This is the `docker/` demo, the baseline of the self-hosted sandboxes in Anthropic's claude-quickstarts repository.